**Reference: file types that Claude Cowork understands**

Claude Cowork is Anthropic's tool for non-coding knowledge work such as research, analysis and document creation. It shares its agentic, step-by-step approach with Claude Code, which is the product built for writing, debugging and shipping software. The formats Cowork can understand fall into seven groups.

| Group | Formats |
|---|---|
| Documents and text | Word (.docx, .doc), PDF (.pdf), plain text (.txt), Markdown (.md), HTML (.html), JSON (.json), CSV (.csv), TSV (.tsv) |
| Spreadsheets | Excel (.xlsx, .xls, .xlsm) |
| Presentations | PowerPoint (.pptx, .ppt) |
| Images | Common formats like .png, .jpg, .jpeg, .gif, .svg, .webp |
| Data and config | YAML (.yaml, .yml), XML (.xml), TOML (.toml) |
| Notebooks | Jupyter (.ipynb) |
| Code files | Python (.py), JavaScript (.js), TypeScript (.ts), React (.jsx, .tsx), Java, C/C++, Go, Rust, Ruby, PHP, SQL, shell scripts and others |

The code row is open-ended, since Anthropic describes the coverage as "Pretty much any programming language". Beyond the table, plugins can be used to view additional files; a plugin is a single install that bundles tools, knowledge and workflows.

Access to files rests on the user's choice. In the unified Claude experience, which is rolling out across plans, a conversation opens as a chat, and Claude brings in Cowork's capabilities when the task needs them, with permission to read, edit and create the files the user selects.